`getToken()` is the method of the TypeScript `TokenBroker` class, the access token cache in the Zoom plugin's orchestration guide for Claude, that hands out tokens. It returns the cached token only when one exists and the current time is more than 60 seconds (`60_000` ms) before `expiresAt`:

```ts
const now = Date.now();
if (this.state.accessToken && now < this.state.expiresAt - 60_000) {
  return this.state.accessToken;
}
```

When either condition fails, the method starts a refresh or joins one that is already running.